A graduate student writing on corporate partnerships in AI asks whether companies choose a vendor only for speed, or whether stated principles are said to play a part. She needs a documented case where both parties are described as holding common values.

Anthropic's case study on Rakuten and Claude Code offers such a description. It says that Rakuten's AI journey, of which Claude Code is a part, is built on values that Rakuten and Anthropic share around developing helpful, honest and harmless AI. It also states the aim of that journey: to responsibly transform how software is created and delivered to customers. The study adds that Anthropic's commitment to responsible AI aligned with Rakuten's values and, together with a technical breakthrough, helped convince Rakuten's leadership. The student should cite these as Anthropic's characterizations, and the transformation as an aim rather than a completed result.